**Q: Surely I can convert Claude's coordinates for a PDF page using the page dimensions, since I know those?**

Knowing the page size isn't enough. When a PDF goes to the Claude API, its pages are rasterized (turned into pixel images) server-side, at sizes you don't control. Claude's coordinates are pixel positions in the image it processed, so for PDF pages they can't be reliably mapped back to your document.

If you need positions, say to circle a signature line or crop a chart, rasterize the pages to images yourself and send those images. You then know the exact pixel dimensions. Keep each page image within the limits of the model you call (2576 px and 4784 visual tokens on Claude 4.7 and later, 1568 px and 1568 tokens otherwise), and the coordinates match it directly.